# Worked example: from RTMS webhook to signaling handshake

This walkthrough follows the low-level connection example in the RTMS connection reference of the Zoom plugin (`partner-built/zoom-plugin`, knowledge-work-plugins repository). The code is Node.js and loads two modules, `ws` and `crypto`. It starts when an `rtms_started` webhook arrives.

**Reading the payload.** The function takes `server_urls` and `rtms_stream_id` from the webhook and chooses one ID. Meetings and webinars supply `meeting_uuid`; Video SDK supplies `session_id`.

```javascript
const WebSocket = require('ws');
const crypto = require('crypto');

const { server_urls, rtms_stream_id } = webhookPayload;
const idValue = webhookPayload.meeting_uuid || webhookPayload.session_id;
```

**Signing.** Client ID, ID value and stream ID are joined with commas, then hashed with HMAC-SHA256 using the `ZOOM_CLIENT_SECRET` environment variable as the key. The output is a hex digest.

```javascript
const signature = crypto
  .createHmac('sha256', process.env.ZOOM_CLIENT_SECRET)
  .update(`${process.env.ZOOM_CLIENT_ID},${idValue},${rtms_stream_id}`)
  .digest('hex');
```

**Opening the signaling socket.** The WebSocket goes to `server_urls` and carries two headers, one for the stream ID and one for the signature.

```javascript
const signalingWs = new WebSocket(server_urls, {
  headers: {
    'X-Zoom-RTMS-Stream-Id': rtms_stream_id,
    'X-Zoom-RTMS-Signature': signature
  }
});
```

**Sending the handshake.** Once the socket opens, the client sends msg_type 1 with seven fields.

```javascript
signalingWs.on('open', () => {
  signalingWs.send(JSON.stringify({
    msg_type: 1,
    protocol_version: 1,
    client_id: process.env.ZOOM_CLIENT_ID,
    meeting_uuid: idValue,
    stream_id: rtms_stream_id,
    signature: signature,
    media_type: 9  // AUDIO(1) | TRANSCRIPT(8)
  }));
});
```

Suppose the webhook came from a Video SDK session. The payload then has no `meeting_uuid`, so `idValue` holds the `session_id`. That session ID goes into the signed string and also into the handshake field named `meeting_uuid`, which accepts either kind of ID.